**Availability of reports that cover tagged chats and sessions**

An eligible Claude Enterprise organization can report usage and cost by tag across projects, chats and sessions, including tagged Claude Code and Cowork sessions that sit outside any claude.ai project. This reporting, which uses chat and session tags in the Usage and Cost Analytics API, is a beta capability. The beta header that goes with it is `analytics-usage-cost-2026-08-24`.